# Handover note: taking over plugin releases

You now own the job that creates our plugins with `POST /v1/organizations/plugins`, part of the Plugins API for Claude Enterprise organizations. Most failures you will see involve names or server errors, so here is how I read them.

The job sends no `marketplace_id`, which means plugins land in the library marketplace, the default that is created the first time it is used. That destination has its own check: `409` `skill_name_taken` appears when one of the plugin's skills is named like an organization skill. Ask the author to rename the skill, or have the organization skill removed in claude.ai.

With `409` `plugin_name_taken`, the marketplace already has a plugin of that name. It could be ours, because the SDK can resend a failed upload without being told to. Work out first whether an earlier attempt was stored. Upload a version to `details.plugin_id` only when that is the plugin we meant to update, as someone else might have made it. If it is not, or the field is missing, edit `name` in the manifest.

A `409` lacking `error_code` has two possible causes: another upload of that name to that marketplace is running, or a plugin the API does not list owns the name. Retry with backoff. Past a few minutes, pick a different manifest `name`.

Never read a `5xx` as "nothing happened." On `503` `registration_pending` the plugin exists but its registration is unfinished. Do not repeat the create. Send the same files to `POST /v1/organizations/plugins/{plugin_id}/versions`, using `details.plugin_id`. After any other `5xx`, check whether the upload was stored.